**What Claude Code in GitHub Actions sends when loading feature flags**

Anders maintains the workflows of an open-source library and is writing a contributor note on how its Claude Code automation works. He wants to state accurately whether the repository name, or the name of whoever triggered the run, is involved when Claude Code loads its feature flags.

Claude Code 2.1.359 (January 5, 2027) changed Claude Code in GitHub Actions to load feature flags without naming the repository or who started the run. The stated reason was that no flag uses those names.

Anders can write that, from 2.1.359, feature flags still load in GitHub Actions and neither name is given when they do. His note should stay within that scope, since the change is about loading feature flags.